**Keeping test traffic from running up the bill**

A recipe app's team calls the Claude API from both staging and production. After a test script looped overnight, a developer wrote a counter that halts staging calls once they pass a threshold, and now somebody has to maintain it.

Workspaces give staging its own limits on the platform. Every Claude Console organization, the kind used for building with the Claude API, has a default workspace, and more can be added, such as one for each team or environment. A workspace that you add can have its own members, its own spend limits, and its own rate limits.

The team can add one workspace for staging and another for production. Staging gets a low spend limit, a modest rate limit, and the developers who test there as members. Production gets its own limits and member list. Each request to Claude runs in one workspace.